**Is there a sample plugin in anthropics/claude-plugins-official that shows how Anthropic builds them?**

Yes, look at `/plugins/example-plugin`. The README of anthropics/claude-plugins-official points to that folder as the reference implementation. It sits inside `/plugins`, the top-level folder for internal plugins, which Anthropic team members develop and Anthropic maintains. Every folder in `/plugins` is checked on each pull request, whether or not `marketplace.json` lists it. If you are an outside developer, keep in mind that `/plugins` is for Anthropic's own work. A third-party plugin is submitted at claude.ai/directory/manage, and the README says not to open a pull request against the repository.